**Q: If I mistype a field ID, the research-agent pdf skill's fill script just writes the PDF without checking anything, doesn't it?**

It does check. In the pdf skill of the research-agent demo in anthropics/claude-agent-sdk-demos, the filled-in PDF is created with this command, run from the directory containing FORMS.md:

```
python scripts/fill_fillable_fields.py <input pdf> <field_values.json> <output pdf>
```

Here `field_values.json` is the file listing the value to enter for each field. According to FORMS.md, the script verifies that the field IDs and values you provide are valid. If it prints error messages, the instruction is to correct the affected fields and try again. Valid field IDs are the ones reported by `extract_form_field_info.py`.